Walking through every Claude Managed Agent on Amazon Bedrock can take several calls to the beta `GET /anthropic/v1/agents` endpoint, each one continuing where the last stopped. Every response that has more results carries an opaque cursor prefixed `page_`, and the client sends it back unchanged in the `page` query parameter. That cursor is the `next_page` field, and the loop ends once the field is null or absent.

```json
"next_page": "page_N"
```